The developer of a film-festival scheduling assistant switched his Java code over to the client's early-access methods, yet he never told the request which early capability he wanted, and he wonders what is still missing.

Using a beta feature in the Anthropic Java SDK has two parts. First, the call goes through `client.beta()`, which exposes most beta API features. Second, the particular feature is enabled by adding its beta header with `.addBeta()` on the message parameters builder. He had done only the first. Here are both, with context editing as the example feature:

```java
client.beta().messages().create(
    MessageCreateParams.builder()
        .model(Model.CLAUDE_OPUS_5_6)
        .maxTokens(1024L)
        .addBeta(AnthropicBeta.CONTEXT_MANAGEMENT_2025_06_27)
        .addUserMessage("Hello, Claude")
        .build());
```

The builder here comes from `com.anthropic.models.beta.messages.MessageCreateParams`. Beta features are released before general availability so that Anthropic can collect early feedback and test new functionality.